How much you want to host decides the Claude Managed Agents option. If you take on the tool workspaces plus the service, and may route inference to Anthropic or another provider, the option is self-hosted Managed Agents. Hosting only the workspaces, with Anthropic running the service and model, is called self-hosted sandboxes. Hosting nothing, so that Anthropic supplies all three layers, is the default arrangement, named cloud sandboxes.